A developer of a spreadsheet-macro assistant wants Claude to reread particular parts of a long script and add code at exact spots. When Claude asks to see a file, her application returns the raw text, and she wonders whether numbering the lines is worth the effort.

For the Claude API's text editor tool (`str_replace_based_edit_tool`), line numbers in a `view` result are not required. They are essential, however, for two parameters to be used successfully: `view_range`, which selects a span of lines to examine, and `insert_line`, which sets the line after which the `insert` command adds text. Her product depends on both, so she prepends a number to each line in the `tool_result` block that carries the file back to Claude:

```json
{
  "type": "tool_result",
  "tool_use_id": "toolu_01AbCdEfGhIjKlMnOpQrStU",
  "content": "1: def is_prime(n):\n2:     if n <= 1:\n3:         return False"
}
```